# How to Summarize a PDF with the Claude API in Python

Claude can read a PDF file directly. In Python, the job takes three steps: encode the file, wrap it in a document block, and send that block with an instruction.

**Step 1: Encode the file.** Base64 is an encoding that represents binary data as text. Open the PDF in binary mode with `"rb"`, base64-encode its bytes, and decode the result into a string.

```python
import base64

with open("earth.pdf", "rb") as f:
    file_bytes = base64.standard_b64encode(f.read()).decode("utf-8")
```

**Step 2: Describe the file in a document block.** A content block is one typed piece of a message. The block for a PDF has the type `"document"` and a `"source"` object with three fields: the source type `"base64"`, the media type `"application/pdf"`, and `"data"`, which holds the encoded string from step 1.

**Step 3: Put the document and the instruction in one user message.** The message content is a list. The document block comes first, followed by a text block that says what Claude should do. In the code below, `add_user_message` is a helper function that adds a user message to the `messages` list, and `chat` is a helper that sends the conversation to Claude.

```python
messages = []

add_user_message(
    messages,
    [
        {
            "type": "document",
            "source": {
                "type": "base64",
                "media_type": "application/pdf",
                "data": file_bytes,
            },
        },
        {"type": "text", "text": "Summarize the document in one sentence"},
    ],
)

chat(messages)
```

Here `earth.pdf` is a Wikipedia article about Earth saved as a PDF, and the text block asks Claude to reduce it to one sentence.